**Q: We shipped an app on the OpenAI Agents SDK last year and now want to move it to Claude. I can't tell what happens to our guardrails and handoffs. Is there a worked port anywhere?**

Yes, read "Migrating from the OpenAI Agents SDK", a March 2026 recipe by Preston Tuggle in the Claude Cookbook (platform.claude.com/cookbook). Its target is the Claude Agent SDK. The recipe takes the primitives an OpenAI Agents SDK app is built from, namely tools, guardrails, sessions, and handoffs, and maps each one across. All four mappings run through one example, an expense-approval agent, so you follow a single application through the whole port. Both of the primitives you're unsure about, guardrails and handoffs, are included.